The Data retention page in the Claude Console (platform.claude.com/data-controls/retention) is where you add cloud resources for Enterprise Frontier Safeguards (EFS), a beta feature, on Claude Models on Google Cloud (Anthropic managed). Select **Organization** at the top of the page to add your storage bucket and your encryption key. The bucket is required. The key is optional, and a workspace that doesn't have one of yours uses an Anthropic-managed key.